The release archive of self-hosted Claude Managed Agents has to contain a `compose` directory for the Docker Compose quickstart commands to match it. An archive that lacks the directory holds an earlier release. In that case, ask your Anthropic account team for the current release. A deployment that is already running moves to the current release through the upgrade procedure for self-hosted Claude Managed Agents. The Compose stack itself is for development, not for production.